**Cloud environment** is the setting that picks the environment for a Claude Code cloud scheduled task (formerly a routine, in research preview). Find it below **Trigger** in the creation dialog, or under **Advanced settings > General**. The environment controls three things: the level of network access during each run, the environment variables Claude can use, and a setup script that installs dependencies and tools. The script's result is cached, so it doesn't re-run on every session. If an environment is already selected, you can keep it or choose a different one.